**Compaction on the way out and on the way back: a textbook view of the C# beta endpoint**

Compaction is a beta capability of the Claude API, and the Anthropic C# SDK represents it twice, once as a request setting and once as a kind of response block.

On the request, two properties work together. `Betas` carries the flag `compact-2026-01-12`, and `ContextManagement` takes a `BetaContextManagementConfig` whose `Edits` list includes a `BetaCompact20260112Edit`. Both belong to the `MessageCreateParams` class of `Anthropic.Models.Beta.Messages`, whose name has no prefix.

```csharp
using Anthropic.Models.Beta.Messages;

BetaMessage resp = await client.Beta.Messages.Create(new MessageCreateParams
{
    Model = "claude-opus-5-6",
    MaxTokens = 16000,
    Messages = messages,
    Betas = ["compact-2026-01-12"],
    ContextManagement = new BetaContextManagementConfig
    {
        Edits = [new BetaCompact20260112Edit()],
    },
});
```

On the response, `Compaction` is one of the 18 variants of `BetaContentBlock`, the union type of the items in `resp.Content`. Each variant has a matching `TryPick*` method, and the full set is easier to remember in groups:

- Model output: `Text`, `Thinking`, `RedactedThinking`
- Tool calls: `ToolUse`, `ServerToolUse`
- Tool results: `WebSearchToolResult`, `WebFetchToolResult`, `AdvisorToolResult`, `ToolSearchToolResult`, `CodeExecutionToolResult`, `BashCodeExecutionToolResult`, `TextEditorCodeExecutionToolResult`
- MCP: `McpToolUse`, `McpToolResult`, `McpToolListing`
- Remaining: `ContainerUpload`, `Compaction`, `Fallback`

A call to `block.TryPickCompaction(out BetaCompactionBlock? compaction)` picks out the compaction block. The expression `compaction.Content is not null` is false when compaction failed. That boolean is the value to report, since the content may include secrets and should be neither shown nor logged.